**Q: Our app keeps the Claude model name in an ordinary Go `string` variable. Do I need a lookup table that maps it to an SDK enum?**

You don't. The Claude API Go SDK declares `anthropic.Model` as an alias for `string`, which makes the two the same type. Whatever plain model id you hold can go straight into the `Model` field of `anthropic.MessageNewParams`, with no typed constant involved.

```go
var modelID string = "claude-opus-5-6"

params := anthropic.MessageNewParams{
    Model:     modelID,
    MaxTokens: 16000,
    Messages: []anthropic.MessageParam{
        anthropic.NewUserMessage(anthropic.NewTextBlock("Summarize this changelog.")),
    },
}
```

A literal works equally well: `Model: "claude-opus-5-6"` selects Claude Opus 5.6.